A dashboard that shows organization or workspace rate limits should read its data page by page, the same way it would read members or workspaces from the Claude Admin API. One response cannot be assumed to hold everything, because pagination has applied to these reports from launch. SDK code uses its language's auto-paging mechanism, and curl code follows cursor pagination. The two lists concerned are `rate_limits` and `workspaces.rate_limits`, as spelled in the Python SDK under `client.beta.organization`.